**When images must be rebuilt or a step skipped**

An engineer verifying one Claude Enterprise MCP tunnel release while holding images built on another has to rebuild them on the release under verification. An engineer adding a host by copying the first host's files, or resuming an install where the work is already done, skips a preliminary step. Both rules concern the forward proxy, which otherwise gets set up ahead of the install on any network that has one.